**Switching accounts in the Microsoft 365 connector**

Claude's Microsoft 365 connector holds one Microsoft account at a time. On Free, Pro, Max, and Ultra plans, changing between a work or school account and a personal account means disconnecting and then connecting again. When you reconnect, choose the account type you want and sign in with it. Choose a personal account in Claude on the web. Team and Enterprise plans aren't shown the personal account option.